**How long can a Claude Managed Agents session keep going with no human input on Claude Platform on AWS? My job might need ten hours.**

Up to 6 hours. A session counts as autonomous while it runs without any user events, and once it has done so for 6 hours, it has to be reauthenticated before it continues. This is one of the ways Claude Platform on AWS differs from first-party Claude Managed Agents, so a job ported from there may meet the requirement for the first time.

Reauthenticating is a matter of sending the session an event with the user role, and any user-role event qualifies. For a ten-hour job, have your application ready to send one, because the session won't carry on past the 6-hour mark of autonomous running until it receives that event.